**The bad actor ranking in Claude for Manufacturing**

Claude for Manufacturing is a plugin in Anthropic's GitHub repository anthropics/claude-plugins-official. Its skills cover plant work: quoting make-to-order jobs, writing nonconformances and 8Ds, diagnosing breakdowns, and reporting the morning numbers. The plugin's README describes it as a reference implementation that is not actively maintained or monitored, is not accepting contributions, and is provided AS IS, without warranty.

One of these skills, breakdown-diagnosis, works in two modes. Normal mode goes deep on one asset and asks what is wrong with this machine right now; its reader is a technician holding a wrench. Batch mode, called the bad actor ranking, covers every asset and asks which machines are hurting the plant most over time; its reader is a maintenance manager holding a budget. Batch mode is built as a mode of the skill rather than as a separate report.

A "bad actor" is the asset causing the most downtime. According to the skill, the ranked list of bad actors is what maintenance managers use to decide where to spend, whether on a rebuild, a replacement, an overhaul of PM (preventive maintenance), or a spare that nobody currently stocks.

The skill tells Claude always to rank the assets twice, once by total downtime minutes and once by failure frequency. The plugin's `daily-production-report` skill ranks its downtime log the same way, and for the same reason: the two orderings expose different problems, and those problems have different fixes. The skill warns that a single ranking hides whichever problem it does not sort by, and that the chronic problem is the one that hides, "because forty six-minute stoppages disappear next to one eight-hour outage."